A lab statistician refuses to sign off on an AI-generated finding until he can rerun the numbers himself and knows what the model was trained on. The Owkin connector in Claude (Research Use Only) meets both demands. Claude can retrieve the underlying raw data from Owkin's Pathology Explorer for independent verification or downstream analysis:

```
Export the breakdown of all cell types for patient TCGA-A2-A0YI-01Z-00-DX1.1CF2EC2D-C722-467F-8832-409B823E8D8F.svs in parquet format, so I can reproduce this analysis.
```

Claude can also query the Pathology Explorer model's technical specifications, including the supported cell types and the pan-cancer training dataset, which helps him check that the model suits the research question:

```
Can you provide an overview of Owkin’s Pathology Explorer model and its capabilities?
```